No upfront costs, no inventory and no monthly fees are the terms that one Claude marketplace listing gives for making and selling custom merchandise. The same listing says that manufacturing, fulfillment, shipping, customer support and sales tax are taken care of on the user's behalf. The company making these claims is Fourthwall, in the listing for its plugin for Claude.